**Reply to a new colleague: "Do I have to protect the read-only memory store myself?"**

You asked about our Go worker for the self-hosted Claude Managed Agents environment (beta, header `managed-agents-2026-04-01`). The session has a memory store attached with `access: "read_only"`, and you wondered whether to add its local directory under `/mnt/memory/` to the path settings by hand.

For the file tools, no. We run `EnvironmentWorker`, the SDK helper that handles polling, setup and tool runs end to end, and it manages the `AgentToolContext` where the path policy lives. It adds every memory store directory of the session to `AllowedRoots`, so `read`, `write`, `edit`, `glob` and `grep` can reach them. For a store attached as `read_only`, it also adds the directory to `ReadOnlyRoots`.

`ReadOnlyRoots` has one narrow effect: `write` and `edit` refuse any path under a listed directory. The option isn't special to memory stores. Any directory that those two tools should leave untouched can be listed there.

Your second question was whether this makes the local copy untouchable by the agent. It doesn't. Both options are guardrails for the file tools, and neither is a sandbox. Our tool list includes `bash`, and a shell command isn't checked against either list, so please don't describe these settings as isolation in the design document.

If you read our Python or TypeScript services, the behavior is the same under other names: `allowed_roots` and `read_only_roots` in Python, `allowedRoots` and `readOnlyRoots` in TypeScript.